"How many can I get wrong?" asks a nursing instructor who grades on a scale where 70% counts as a pass and assumes that the same line holds everywhere. He is about to take the final quiz of AI Fluency for educators, a Claude Academy course, and its threshold is higher than his own. A score of 80% or above passes the quiz, so a result of exactly 80% is enough and the 70% he is used to would fall short. With only 6 questions in the quiz, the margin for mistakes is narrow. Reaching the 80% mark is also what earns him the course's completion badge, which is added to his account after he passes.